A sales engineer helps maintain his team's stored answers and reference material in Vanta. He has new answers to put forward, others waiting for approval, and labels to apply, and he wants to know which plugin tools relate to that work.

The Vanta connector plugin in the Claude marketplace on claude.com lists seven tools in this area. Three name the answer library: `addAnswerLibraryTags`, `addPendingAnswerLibraryQuestionAnswers` and `approvePendingAnswerLibraryQuestionAnswers`. Adding pending answers and approving them appear as two separate tools. Two name the knowledge base: `addKnowledgeBaseResource` and `addKnowledgeBaseTags`. The last two concern tag categories: `createTagCategories` and `addTagsToCategory`.

Whether he can use all seven is a separate matter, since the tools available through the Vanta connector depend on the features that his organization has enabled and on his own permissions.